`CMA_cap_session_spend.ipynb` teaches an enforced spend ceiling on one Claude Managed Agents session. Part of anthropics/claude-cookbooks, it covers the `budget` field on `sessions.create`, whose amount is in cents, so "500" means $5. It also covers the `session.usage` snapshot events, `usage.list_cost`, and the `budget_reached` pause. The cap can be raised, lowered and removed with `sessions.update`, and the notebook shows all three.